In Claude Managed Agents (beta), a `file` resource is an entry in a session's `resources` array that mounts an input file for the agent. The entry points at a `file_id`, so the file has to exist in the Files API before the session is created. With the TypeScript SDK, the upload comes first and the session second:

```ts
const file = await client.beta.files.upload({
  file: fs.createReadStream("data.csv"),
});

const session = await client.beta.sessions.create({
  agent: agent.id,
  environment_id: envId,
  resources: [
    { type: "file", file_id: file.id, mount_path: "/data.csv" }
  ],
});
```